**When the short claude.ai sign-in link is not enough**

Since Claude Code 2.1.330, three commands show a much shorter claude.ai sign-in link than before: `/login`, `claude auth login` and `claude setup-token`. If that short link leads to an error, or if a script needs to read values out of the link, the full version can still be printed. The environment variable for this, introduced in the same release, is `CLAUDE_CODE_FULL_SIGN_IN_LINK`.

```bash
CLAUDE_CODE_FULL_SIGN_IN_LINK=1 claude setup-token
```